**In Claude Managed Agents, is there a way to tag a credential store with my app's own user ID? I'm using Ruby.**

Yes, through the `metadata` hash you pass when creating a vault. A vault is the Managed Agents object that holds credentials for MCP servers. The Ruby SDK (the `anthropic` gem) exposes vaults under its beta namespace, `client.beta.vaults`:

```ruby
vault = client.beta.vaults.create(
  display_name: "Alice",
  metadata: {external_user_id: "usr_abc123"}
)
puts vault.id # "vlt_01ABC..."
```

In that call, `display_name` labels the vault and `external_user_id` records the ID that Alice has in your own system. The object that comes back carries an `id` with the `vlt_` prefix, and that value identifies the vault when you add credentials to it or attach it to a session.